**Q: I'm about to deploy a Claude Enterprise MCP tunnel, and I got the ID and domain secondhand from a chat thread. How do I make sure they're right?**

A: Have an Owner compare them with the tunnel's own page in claude.ai. Don't count on the install to flag a mistake, because the tunnel stack's setup component can't detect a wrong domain.

The values to compare are in `values.yaml` if you deploy with Helm, or in `.env` if you deploy with Docker Compose. On the tunnel's page, the **Tunnel ID** starts with `tnl_`, and the **Domain** looks like `abc123.tunnel.anthropic.com`. In a Helm file, they appear as `tunnel.id` and `tunnel.domain`. Either an Owner or the Primary Owner can do the check, since those roles handle the steps in claude.ai.